**I assumed business-context-agent-brief just dumps everything a company knows into one long document for an AI. Is that how it works?**

No, the skill is described as doing close to the opposite. In the Claude marketplace listing for the Business Context Skills - Automations.app plugin, `business-context-agent-brief` prepares a business context brief for an AI assistant that is both concise and scoped.

The listing names three ingredients for the brief: authorized facts, metric definitions and assumptions. The word "authorized" limits which facts are used, and "scoped" limits what the brief covers. The intended result is a short brief with a defined scope that gives an assistant the facts, the meaning of the metrics and the assumptions to work from.